Row counts look fine in a weekly export job at an architecture firm, yet the column for saved instructions is incomplete for several colleagues. The job reads from the user preferences endpoint of the Compliance API, and the IT engineer who wrote it suspects a bug in her parsing code.

A Claude Platform change explains gaps of this kind. On January 5, 2027, the Compliance API's user preferences endpoint began withholding some members' saved instructions. The endpoint was in beta at the time.

Two adjustments follow for the export job. It should not assume that every member's saved instructions will be returned, because some are withheld. It should also avoid labeling a missing value as "no instructions saved," since the endpoint may have withheld instructions that exist. The change affected some members, not all of them.